**Reference card: how far each unlink reaches**

Before ending a Linked billing connection in Claude Platform OAuth (beta), check how many connections the action will end. A connection ties a customer's Claude organization to their user profile in your organization. Whichever action you pick, new requests that bill the customer stay stopped until you exchange the code of a new approval.

| Action | Where | What ends |
| --- | --- | --- |
| **Unlink** in the row menu under **Linked customers** | Claude Console, your app's **Overview** tab | The customer's connection to that app only |
| **Unlink** in a profile's row menu or at the top right of its page | Claude Console, User profiles page | The profile's connections to all of your apps, test apps too |
| Revocation request with `connection_id` | Back end | That single connection |
| Revocation request with `user_profile_id` | Back end | Every connection of your app on that profile |

Both back-end rows are requests to `https://auth.claude.com/v1/oauth/revoke` that carry your app's client authentication. The two fields are alternatives: `user_profile_id` is sent in place of `connection_id`. Prefer `connection_id` whenever you have it. The profile-wide form also catches a connection that the customer made after you stored your IDs, one that your records may not show.

The revocation response reports its reach in `revoked_connection_ids`, the list of connections the request ended. When that list is empty, the request found nothing to end, usually because the connection was already over or the ID was unknown. Repeating a request that sends `connection_id` is therefore safe. To confirm the outcome, check whether the customer is linked. The Claude API offers a further back-end route for unlinking that this card doesn't cover.